Anthropic's approach to GDPR, the General Data Protection Regulation, is part of a broader stance on data privacy and security that the company describes as holistic. When Anthropic addresses how it handles GDPR and related issues, its stated answer is that it assesses privacy laws and regulations from around the world. It considers those laws together with the needs of its customers, so legal requirements and customer needs enter the same assessment.